**Pulling file IDs out of an Agent Skills response in Python**

*Python SDK, Messages API, Agent Skills. Which field has the generated file's ID?*

It is nested inside the result blocks from the code execution tool, the tool that Skills run through. Walk `response.content` and keep items of type `bash_code_execution_tool_result`. For each, check that its inner `content` has type `bash_code_execution_result`. That object holds a list of `bash_code_execution_output` blocks, and each block carries a `file_id`:

```python
def extract_file_ids(response):
    file_ids = []
    for item in response.content:
        if item.type == "bash_code_execution_tool_result":
            content_item = item.content
            if content_item.type == "bash_code_execution_result":
                for file in content_item.content:
                    file_ids.append(file.file_id)
    return file_ids
```

Hand the collected IDs to the Files API to download the documents.